A harness drops its oldest thinking block at turn 10 and runs three more turns. At turn 14 it reloads the full transcript from storage, dropped block included, and sends it to the Claude API. The thinking blocks generated while the old block was missing are now invalid. Preserved thinking produces this outcome whenever a removed block is put back: the blocks created during the interval in which it was gone stop verifying.